**Q: My Python function returns a dict like `{"event_id": "evt_123", "status": "created"}`. How do I package it so Claude knows which call it belongs to?**

Wrap it in a `tool_result` block, which goes inside a user message. When Claude requests a tool through the Claude API, the response contains a `tool_use` block with a unique `id`. Copy that value into `tool_use_id` to link the answer to the request, and serialize the dict to a JSON string for `content`:

```python
import json

result = {"event_id": "evt_123", "status": "created"}
tool_result = {
    "type": "tool_result",
    "tool_use_id": tool_use.id,
    "content": json.dumps(result),
}
```

In this Anthropic Python SDK example, `tool_use` is the block taken from `response.content`. The matching uses the call's `id`, not the tool's name.